**Does Syracuse University's AI lead think essay assignments still work now that students have AI tools?**

Plain ones invite AI use, in his view. Anthropic's customer Q&A on Syracuse University asked Jeff Rubin, the university's Senior Vice President and Chief Digital Officer, how he addresses concerns about AI being used for cheating. He said that handing out a simple written assignment, such as "write me a paper on this aspect of World War II," is "begging for people to use AI to answer it." Rubin added that he did not mean this as a criticism. His answer to the cheating concern was that faculty must be shown how to change assessment in the age of AI.